Two pieces of certificate work come with a Claude Enterprise MCP tunnel. A certificate authority (CA) has to be created and added, and a server certificate for the proxy in the deployed tunnel stack has to be issued and renewed. The stack's setup component can take on some or all of that. Handing it both pieces is the setup token option. Keeping the CA work while handing over the server certificate is called "your own CA". Keeping both pieces is called "your own server certificate".